A release engineer wanted a script to run at the end of a Claude Code turn, but only in some cases. He added a filter to his `Stop` hook and saw no error, yet the script ran at the end of every turn, as if the filter were not there.

The filter he added is the `matcher` field, which limits when a Claude Code hook fires. Not every hook event supports it. When a `matcher` is added to an event that has no matcher support, Claude Code silently ignores it. `Stop` is one of those events, along with `UserPromptSubmit`, `PostToolBatch`, `TeammateIdle`, `TaskCreated`, `TaskCompleted`, `WorktreeCreate`, `WorktreeRemove`, `MessageDisplay` and `CwdChanged`. They fire on every occurrence.

He can delete the `matcher` line, since it does nothing there. His script receives JSON context about the event on stdin, so it can inspect that input and decide whether to act.